A camera indicator that stays lit, or memory and network usage that continues after the user leaves the page, signals leftover resources from Zoom Probe SDK diagnostics. The remedy involves several calls: `stopToDiagnoseVideo` and/or `releaseMediaStream`, `stopToDiagnose` if the diagnostic is exited early, and `cleanup()` when the route or page is torn down. The partner-built Zoom plugin for Claude lists these in "Probe SDK Common Issues" under the heading "Residual resource usage after diagnostics".